Diagrams and written descriptions of processing pipelines that "nobody remembers building but everyone depends on" can be generated by AI when it traces how data moves through a COBOL system from input to output, Anthropic says. They emerge from a reading of the whole codebase, during which AI finds where programs are entered, follows execution through called subroutines, charts how data passes between modules, and records dependencies reaching across hundreds of files. Anthropic's article on COBOL modernization calls this phase automated exploration and discovery.